**Helping Claude's script know what fields come back**

A script that sorts rows by `revenue` works only if the model knew that such a field exists. In programmatic tool calling on the Claude API, tool results reach Claude's code as strings, and the code has to process them. Stating that a tool returns JSON leads a model such as `claude-sonnet-5-6` to try deserializing the result in code, and a fuller account of the output schema improves its handling. The place for that account is the tool's `description`:

```json
"description": "Look up an employee's expenses. Returns a JSON array of objects with date (string), category (string) and amount (number)."
```